**Q: Checking my understanding of the `k12-lesson-plan-creation` skill: the times on the lesson phases are supposed to add up to the whole lesson length, correct?**

Correct. In the skill's `lesson.json` (anthropics/k12-teacher-skills), each phase of the lesson sequence uses a `phase_header` block, which takes a `name` and `minutes` and renders as an h2 heading with the minutes shown. The `minutes` across all phase headers should sum to `shared.duration`, the lesson length recorded in the file's `shared` content registry.

The two ordinary heading blocks have other jobs. An `h2` marks a sub-section inside a section. An `h3` is a title above one block, such as a table, a list group or the look-fors.